**Q: My Agent SDK app handles permissions in a `canUseTool` callback, but a few Claude Code telemetry events list the decision source as `"config"`. I don't think any settings rule matched. What else could cause it?**

The permission prompt request itself may have failed. Claude Code's `claude_code.tool_decision` OpenTelemetry event reports `source` as `"config"` in that situation too, and not only when a setting, flag or mode decided the call.

Two examples of such a failure are the Agent SDK's `canUseTool` callback or the `--permission-prompt-tool` tool returning an invalid result, and the input stream closing while the request is still pending. Check what your callback returned for those calls and whether the stream stayed open. On v2.1.336 or later, a callback answering with `decisionClassification: "config"` also produces this value.